Reviewing a teammate's pull request for a drone-mapping app, a developer follows the trail of instructions meant for Claude. The entry file says to look elsewhere, the second file says the same, and only the third has real content.

For an Agent Skill, whose entry file is `SKILL.md`, this chain is nested too deeply:

```markdown
# SKILL.md
See [advanced.md](advanced.md)...

# advanced.md
See [details.md](details.md)...

# details.md
Here's the actual information...
```

Claude might read only part of a file that it finds through another referenced file. The reviewer can ask for the flat layout, where basic usage instructions sit in `SKILL.md` itself and each supporting file is one link away:

```markdown
# SKILL.md

**Basic usage**: [instructions in SKILL.md]
**Advanced features**: See [advanced.md](advanced.md)
**API reference**: See [reference.md](reference.md)
**Examples**: See [examples.md](examples.md)
```